The `url` of a tab entry in `browser_state`, the tab report of the Claude API's browser use tool (`browser_toolset_20260801`), is rendered verbatim. The API places it in the text Claude reads exactly as your application supplied it. Because the value comes from the page, it is a prompt-injection surface: whatever a page puts into its address can end up in front of Claude. Your application should sanitize page-supplied URLs before it populates the `tabs` array with them.